`NoMethodError` on `nil` stops a Ruby on Rails admin page at a pet-supplies marketplace. The page capitalizes each project's name in a Claude spend table, and one ID beginning with `chan_` came back without one.

The developer used the correct call: IDs with the `chan_` prefix in Usage and Cost Analytics API project reports (beta header `analytics-usage-cost-2026-08-24`) are named through Get Project Usage. Its `project_name` is `null`, though, when a project is private, deleted, or unnamed, and such IDs might never be matched to names.

Each SDK expresses the missing name differently:

| Language | Field | Missing value |
| --- | --- | --- |
| Ruby | `project_name` | `nil` |
| Python | `project_name` | `None` |
| Java | `projectName` | `Optional.empty()` |
| Go | `ProjectName` | `""` |

PHP spells the field `projectName` and C# spells it `ProjectName`. The Rails page should test for `nil` and print the ID instead.